# How long Claude Code keeps a held cross-session message

When no `crossSessionInbound` value applies, Claude Code compares the permission modes of the sending and receiving sessions and may hold an incoming message from another of your sessions for approval. What happens next depends on the kind of session that received it. The clock involved is `dialogExpiry`, a deadline that is five minutes by default.

**Interactive terminal session.** An approval dialog opens with the sender and a preview of the message. **Approve** hands that one message to Claude, while **Deny** or a dismissal discards it. With no answer by the deadline, the dialog closes and the message is dropped.

**Background session.** While no terminal is attached, the dialog stays open even after the deadline has passed. Once you attach, you get a full deadline period to answer. If that period ends without a response, Claude Code closes the dialog and drops the message.

**Desktop app.** The Desktop app can't display the approval dialog. A held message waits until the `dialogExpiry` deadline, as it does in non-interactive sessions.

**Non-interactive session (`claude -p`).** No dialog can be shown here either. Claude Code keeps the message for the same deadline, delivers it if a mode or settings change allows it in time, and otherwise drops it and reports it as expired to a sender it can reach.

A count limit applies as well as the time limit. Claude Code holds no more than 100 messages, and past that number it drops the oldest.